Google Cloud users reach Claude in an Anthropic managed or a Google managed form of Claude Models on Google Cloud, and AWS users through Amazon Bedrock, Amazon Bedrock (bedrock-runtime) or Claude Platform on AWS. On each of these, as on Microsoft Foundry and the Claude API itself, the thinking feature set by the `thinking` request field is stable. For zero data retention (ZDR) the feature is eligible, although Covered Models come with restrictions.